An IT administrator at a logistics firm was asked by a developer to approve a plugin and noticed a label beside the maker's name. He needed to know what the label actually vouched for. In the Claude plugin marketplace, that field is called the developer tier, and the value he saw was Verified. The marketplace defines it in one line: "Verified plugins come from developers whose identity Anthropic has verified." The statement concerns who the developer is. The plugin in question, Codetenet, is one example: its listing shows the Verified tier and names Kasadara Technology Solutions as the maker, so the label tells him that Anthropic has verified that developer's identity. A "Learn more" link sits next to the definition on the listing.